Designing the fetch step for a plugin documentation generator, a developer at an elevator maintenance company plans two success checks: the status code, and the byte count against the size the server reports.

Neither check is enough with the Plugins API download endpoint, `GET /v1/organizations/plugins/{plugin_id}/versions/{version}/content` (scope `read:plugins`). An incomplete download can still have the status `200`, and the response does not state the archive's size, so there is nothing to compare the byte count with.

Check instead that the saved `.zip` opens. Python's standard library can do it:

```python
import zipfile

with zipfile.ZipFile(path) as archive:
    assert archive.testzip() is None
```

Here `path` is the downloaded file. Mark the version as fetched only after the check passes.

The endpoint requires an Enterprise Admin API key. The Plugins API is restricted to Claude Enterprise organizations, and is unavailable to Claude Console organizations or when HIPAA readiness is enabled.